**Prompt review: improving searches through Claude's Microsoft 365 connector**

These review notes cover four prompts from a user with a work or school account, the account type that SharePoint and Teams prompts require.

**Prompt 1: "Find architecture stuff."**
This names no place to look. Specify a location such as a site name, a date range, or a document type. Revision: "Search the Engineering team site in SharePoint for architecture documents."

**Prompt 2: "Tell me about sales strategy, the roadmap, and what Sarah thinks."**
Several questions are packed together, and simpler, focused ones work better. Revisions: "Find PowerPoint presentations in SharePoint about sales strategy" and "Show me Teams discussions with Sarah about the product roadmap." Exact phrases improve matching, and names, projects, and technical terms deserve a spelling check.

**Prompt 3: "Open the plan I just saved."**
Claude found nothing, and rewording alone may not fix that. The user should verify that the document opens directly in Microsoft 365 and that it lives in SharePoint or OneDrive rather than locally on their machine. A recent upload may need time before it becomes searchable. After that, the prompt should give the exact file name or unique keywords, along with the SharePoint site or library.

**Prompt 4: "Read the team's OneNote notebook."**
No phrasing will make this succeed, because the connector doesn't support OneNote. The notebook shows up in SharePoint search results, but opening it returns a "mime type 'application/msonenote' is not allowed" error. The user should export the needed pages or sections to Word or PDF in the same library and point Claude at the export.